**Q: So the productivity gain from AI coding is mostly engineers finishing the same tasks faster, isn't it? I assumed that's what Anthropic found internally.**

Not mainly. Internal research at Anthropic, cited in its 2026 Agentic Coding Trends Report, found that engineers reported a net decrease in time spent per task category, so time savings did appear. However, they reported a much larger net increase in output volume. The report says this pattern suggests that AI raises productivity primarily through greater output rather than simply doing the same work faster. Its examples of greater output are more features shipped, more bugs fixed and more experiments run. Both findings rest on what the engineers themselves reported.